# Worked example: a few very slow tasks in a Claude API assistant

A team's assistant on the Claude API answers most questions at an acceptable speed, but a handful take far longer. The typical wait and this slow tail respond to different levers, so the team starts by finding out why the slow tasks are slow. Their timing logs show four groups.

**Group A does long work.** Limits and signals fit these tasks. A limit has a price: each stop that fires costs an answer. Before setting one, the team counts on recorded runs how many tasks it would have stopped. Thinking is most of the output here, so they also test lower effort, set per message because the turns differ. Turning thinking off stays in reserve as the steepest trade. Either choice gives up capability directly, so they run the eval and check both the typical wait and the tail.

**Group B shows variance.** A hedged request, which is a second attempt started when a task reaches a deadline, targets this pattern. Every task that reaches the deadline adds the cost of that second attempt.

**Group C stalls.** The levers for stalls are retry settings, rate-limit headroom and moving compaction off the user's path.

**Group D is the first request after a quiet spell.** The prefix is long and traffic comes in bursts, so three prompt-caching levers apply: pre-warming, a longer cache duration and keep-alives. All are billed, and the team lists them as paid options. With steady traffic or a short prefix, none of them would have helped.

The team times each change alone against the current setup, then times the helpful ones together, because effects don't simply add. Differences inside the run-to-run noise go into the report as "can't tell".